The Claude Code extensions for VS Code and JetBrains are available in a Claude Enterprise organization with the HIPAA configuration applied, and their sessions do get that configuration. They are still not covered under the organization's Business Associate Agreement (BAA) with Anthropic. Although the extensions run on a member's computer, Claude Code (local mode) includes only the terminal and the Code tab of Claude Desktop. Protected health information must be kept out of extension sessions.